**The `<server>:<skill>` name for MCP skills**

`<server>:<skill>` is the naming pattern for a skill that an MCP server provides in Claude Code (v2.1.331 or later). The server's name comes first, then a colon, then the skill's name. If you added a server named `docs` that has a `pdf` skill, the skill is called `docs:pdf`. Typing that name as a command runs it, here on `report.pdf`:

```text
/docs:pdf report.pdf
```

Servers from connectors and plugins add a prefix to this name.